Dana, a sales analyst, asks Claude in her team's Slack channel for figures from the company's internal reporting API, and it works. Later she asks the same question in a one-to-one direct message with Claude, and Claude can't reach the API. She has connected her own Claude account.

This is how federated agent access in Claude Tag behaves. The feature lets Claude prove its identity to company systems with a short-lived signed token, and that token represents the organization's agent identity. In Slack channels, Claude acts under that identity, so federated connections work there. One-to-one direct messages from members who have connected a Claude account run under the individual's own account instead, and federated connections don't work in them.

Dana should ask her question in a Slack channel where the connection applies.